"Show account numbers masked" is one of the account-only systems rules in Anthropic's Claude for Financial Advisors plugin. Everything shown to the advisor or written into a document displays each account number masked, never in full. A read, the lookup of data in a system such as a custodian, still needs a way to find each account, and it gets one in its dispatch, the instructions it is sent with. Where the system gives its own key for an account, the dispatch carries that key. Otherwise it carries the full number.